**Glossary: four terms for serving a Claude support chatbot over HTTP**

Once a customer support chatbot built on the Claude API is wrapped in an HTTP service, a small vocabulary describes how that service behaves. The last three entries below are the characteristics suggested for such a service: Server-Sent Events, caching and context retention. They are properties the service could have. The first entry explains the idea behind the first of them.

**Streaming.** Delivery of an answer piece by piece while it is still being generated. Streaming targets *perceived* response time, meaning how long the wait feels to the customer. It matters when replies may run long, such as a full explanation of an insurance policy. The customer starts reading early and does not have to wait for generation to end, which can improve engagement and satisfaction.

**Server-Sent Events (SSE).** A way for the chatbot's server to stream responses to the client in real time. SSE covers the link between your service and the customer's chat client. For an application that works with a large language model (LLM), the result is a smooth, interactive experience.

**Caching.** Keeping earlier results available for reuse inside the HTTP service. Two benefits can follow: responses come back faster, and the service makes fewer unnecessary API calls.

**Context retention.** Holding on to the state of a conversation when the user navigates away and later returns. Its purpose is continuity. A customer who leaves the chat to find a policy number should be able to come back and carry on with the same exchange.